Deleting a material is harder to decide on when you aren't sure what else in the Blender file depends on it. For a material named "Glass_Tinted", you could ask Claude for every object, node group and Geometry Nodes setup that uses it, along with an account of what removal would break. The same request works for an object. Claude Desktop gathers the answer from the open scene using the Blender connector.